# Code Review: Adding Prompt Caching to a Claude API Request

The pull request tries to enable prompt caching, which lets Claude reuse its processing of repeated content. The user message is currently written like this (JSON):

```json
{"role": "user", "content": "Hi there!"}
```

**Comment 1: the shorthand form cannot carry a breakpoint.** A cache breakpoint is a `cache_control` field set to `{"type": "ephemeral"}`, and a plain string has no slot for it. Rewrite the content as an explicit text block:

```json
{
  "role": "user",
  "content": [
    {
      "type": "text",
      "text": "Hi there!",
      "cache_control": {"type": "ephemeral"}
    }
  ]
}
```

**Comment 2: this test won't show caching.** "Hi there!" is far below the minimum cacheable length, which depends on the model. Claude will process it uncached and return no error, so the test would pass while caching nothing. Use a long prompt, and check `usage` in the response: when `cache_creation_input_tokens` and `cache_read_input_tokens` both read 0, no caching took place.

**Comment 3: other blocks accept breakpoints too.** The PR only considers text blocks. System prompts, tool definitions, image blocks, and tool use and tool result blocks can all hold one.

**Comment 4: plan around processing order.** Claude works through tools, then the system prompt, then messages. Keep that sequence in mind when choosing where each breakpoint goes.

**Comment 5: stay within the limit.** Each request may contain up to four breakpoints in total. One on the tools and another midway through the conversation history keeps some flexibility when separate parts of the request change.